The `id` field of `BetaManagedAgentsDeletedMemory` is deprecated. That object is the confirmation returned by the Claude API's beta Delete a Memory endpoint, and its `id` string holds the ID of the deleted memory, a `mem_...` value. The `memory_id` field carries the same ID and is the one to use in its place.